**The scan passed, yet a member still lacks the plugin**

Two separate conditions stand between a Claude Enterprise member and an organization-owned plugin when content scanning is on. First, the served version must not be blocked. A scan that is `processing`, assessed `fail` or `unknown`, or `errored` for any reason besides `scan_unavailable` removes the plugin, with no older version substituted. Second, the plugin must be available to that member. If the Plugins API shows `pass` or `warn` in `content_scan` and the plugin is still missing, inspect its installation settings.